The "Essential Verification" checklist of the xlsx skill, in the excel-demo of anthropics/claude-agent-sdk-demos, has three items. The first is to test 2-3 sample references and confirm that they pull the correct values before building the full model. The second is column mapping: Excel columns must match, and the skill's example is that column 64 is BL, not BK. The third is the row offset, since Excel rows are 1-indexed and DataFrame row 5 corresponds to Excel row 6.